**Got a refusal from Claude but `fallback_credit_token` is empty. What's left to retry?**

At most one attempt remains. Fallback credit (Claude API beta, header `fallback-credit-2026-07-01`) discounts a retry only when it sends the refusal's token, so both token-bearing attempts, the continuation and the unchanged resend, are skipped. That leaves a plain resend of the original messages to the fallback model at the normal price, and only if no server tools ran:

```python
attempts = []  # no token, so no token-bearing attempts
types = {block.type for block in response.content}
if types.isdisjoint({"server_tool_use", "mcp_tool_use"}):
    attempts.append((messages, None))
```

If the refused response contains a `server_tool_use` or `mcp_tool_use` block, the list stays empty and nothing is resent, because a tokenless retry would run those tools again.